**Briefing: How the law-student Setup Interview Keeps Its Profile Accurate**

The law-student plugin in Anthropic's claude-for-legal repository stores what it learns about a student in a practice profile, a CLAUDE.md file under the plugin's config directory. The cold-start-interview skill writes that file and carries several instructions about its accuracy.

**Answers are reviewed twice.** Ahead of writing, Claude is told to go back over the captured answers and catch contradictions, drifted specifics and gaps worth naming. Once the file is written, the student gets a direct check: "Here's what I captured — anything wrong?"

**Thin input is labeled.** The intake of outlines, exams and other study materials aims for 10 to 20 items. A student who shares fewer than 10 ends up with a `LIMITED DATA` flag in the profile.

**Connectors must prove themselves.** A ✓ is allowed only after an MCP tool call has actually succeeded. Connectors that are configured but untested receive ⚪ and a one-line how-to for confirming them. The skill bans a ✓ based on `.mcp.json` declarations alone, on the ground that it would mislead users into believing something is wired up when it is not.

**Unfinished and finished setups are told apart.** With no file, the interview begins. A file containing `<!-- SETUP PAUSED AT: -->` leads to an offer to resume from that section. `[PLACEHOLDER]` markers without a pause comment lead to a choice between starting fresh and picking up where the placeholders begin. A fully populated file counts as already configured, so setup is skipped unless the student passes `--redo`.